Support for the Messages API fits in a single row: the status is "Available" and the models are "All models". No second row restricts this direct prompting interface to part of the Claude lineup. Models as different as `claude-haiku-5-5`, `claude-sonnet-5-6`, `claude-opus-5-6` and `claude-mythos-5-2` are all supported. The row describes availability only, and zero data retention eligibility is a separate status that has restrictions for Covered Models.